**What kinds of content can an MCP content block be?**

*I'm writing a type guard for content blocks in my Model Context Protocol client. Which variants do I have to handle?*

Five, if you target the MCP schema version 2026-07-28. There, `ContentBlock` is defined as a union of these types:

- `TextContent`, with `type: "text"`
- `ImageContent`, with `type: "image"`
- `AudioContent`, with `type: "audio"`
- `ResourceLink`, with `type: "resource_link"`
- `EmbeddedResource`, with `type: "resource"`

Each member carries its own literal `type` string, so your guard can branch on that field. Watch the last two names: an embedded resource uses the short value `"resource"`, while a link uses `"resource_link"`. Any value typed as `ContentBlock` in this schema version is one of those five.